# Troubleshooting: an uploaded custom skill misbehaves in Claude

This entry covers custom skills, which are folders containing a `skill.md` file of metadata and instructions for Claude. It assumes a Free, Pro, Max, Ultra, Team or Enterprise plan with code execution enabled, which skills require.

**Symptom: Claude answers without using the skill.**
Start in your skills list and confirm that the skill is enabled. Then send several different prompts that should trigger it, and review Claude's thinking on each to see whether the skill is being loaded.

If it isn't, work on the `description` field, because Claude relies on the description to decide when to invoke a skill. A vague line says nothing about timing:

```
description: Helps with branding
```

A specific one states what the skill does and what it applies to:

```
description: Apply Acme Corp brand guidelines to presentations and documents, including official colors, fonts, and logo usage.
```

**Symptom: the wording needs changes in several places.**
While iterating on a skill with Claude in chat, the skill files open beside the conversation. Highlight the text to change, click "Edit with Claude," and type your request. In a multi-file skill, you can leave edit requests across the files and send them together, and Claude applies them in one pass.

**Symptom: one skill has to refer to another.**
Skills can't explicitly reference other skills. Claude can, however, use multiple skills together automatically, so keep each skill separate and give each its own specific description.